**Helping a user who is stuck on a prompt's options**

A user who sees a question from a Claude Code slash command but cannot choose an answer gives the command's author four things to review. Each option has a `label`, which should be clear, and a `description`, which should be helpful. The list may contain too many options, and `multiSelect`, which is `true` for multiple selection, may be set wrongly.

```typescript
{
  label: "JWT",
  description: "Stateless, good for APIs"
}
```

The four checks are the advice for AskUserQuestion prompts in the troubleshooting guide of the command-development skill, found in the plugin-dev plugin of anthropics/claude-plugins-official.